**Q: My valuation isn't done yet, but I'd love to see a draft. If I run the report step of Anthropic's initiating-coverage skill now, it's meant to put placeholders in the gaps, right?**

No, the instructions say the opposite. In the equity-research plugin of Anthropic's financial-services repository, Task 5 (Report Assembly) tells Claude to stop immediately if any of Tasks 1, 2, 3 or 4 is incomplete, and to tell the user which tasks must be finished first. Valuation is Task 3, so your case triggers that stop. The wording is explicit: "Do not attempt to create placeholder content, substitute missing sections, or assemble an incomplete report." The reason given is that the report needs all of its inputs in order to be publication-ready.